**Reading a pasted link and also looking things up**

*People paste article links into my app and want summaries. Sometimes they ask an open question with no link at all. Do I have to pick one Claude API tool per request and route between them?*

Those are two jobs with a tool for each, and one request can carry both. Retrieving the content of a page is the job of the web fetch tool, named `web_fetch`. Searching the web is the job of the web search tool, named `web_search`. List only the one a task needs, or list them together:

```json
[
  { "type": "web_search_20260318", "name": "web_search" },
  { "type": "web_fetch_20260318", "name": "web_fetch" }
]
```

Both run server-side, so your app executes neither of them.